**Identifying Claude Code subagent requests in headers and traces**

Anyone who needs to tie an API request to a subagent and its parent got two sets of identifiers from Claude Code 2.1.139 on May 11, 2026. In OpenTelemetry (OTEL) traces, they were the `agent_id` and `parent_agent_id` attributes on `claude_code.llm_request` spans. On the API requests that subagents sent, they were headers named `x-claude-code-agent-id` and `x-claude-code-parent-agent-id`.